**Adding house rules without erasing the server's**

Ingrid leads developer experience at a shipping firm and wants every Claude Code session to follow the team's coding conventions. She tacked a file onto the end of the launch command:

```bash
exec "$CLAUDE_RUNNER_CLAUDE_BIN" "$@" --append-system-prompt-file /opt/house-rules.md
```

This does more than she intended. Her firm has a Claude Code self-hosted environment (public beta on Team and Enterprise plans), where the runner passes Anthropic's control plane prompts to her wrapper script inside `"$@"`. On a runner at v2.1.281 or later, these arrive as file flags. Each prompt file flag takes one value, and Claude Code keeps the last occurrence, so Ingrid's file replaces the server's appended instructions.

To layer her conventions on top of the server's, she should remove the extra flag and put the text in the runner image's `CLAUDE.md`. The runner seeds that file into every session's user-level config.